**Tracking what became of a uuid-stamped message**

Whether a message stamped with a uuid was `queued`, `started`, `completed`, `cancelled` or `discarded` became visible in release 0.3.206 of the Claude Agent SDK for TypeScript. That release also corrected zero-API results, which had been reporting a stale `duration_api_ms` value. The per-message states are delivered in both stream-json and SDK sessions, in frames named `command_lifecycle`.